**Q: I assumed I could reject every single cookie on claude.ai. Isn't that what opting out means?**

No. Anthropic has a category called necessary cookies, and those cannot be refused. They provide the basic functionality of Anthropic's Services, for example authentication, site preferences and security.

One of the site preferences covered by necessary cookies is the cookie opt-out preference itself, so your opt-out choice is handled by a cookie in the category that can't be refused. The other two categories on Anthropic's websites, analytics cookies and marketing cookies, are different: Anthropic describes both as not necessary to deliver its Services, and it offers controls over how and when your personal data is shared or used.